A security engineer reviews a setup in which several Claude Code sessions run side by side and pass messages to one another. His question is direct: if one session tells another to approve an action, does the receiver treat that as coming from the human user?

Since Claude Code 2.1.166, it does not. That release hardened cross-session messaging. Messages relayed through `SendMessage` from other Claude sessions no longer carry user authority. Two consequences follow. Receiving sessions refuse relayed permission requests, and auto mode, one of Claude Code's modes, blocks them. In the engineer's setup, one session therefore cannot stand in for the user by relaying a permission request to another through `SendMessage`.